**Totals, events, and structure: three kinds of data about a Claude organization**

Questions about an organization's use of Claude tend to ask for one of three shapes of data, and the shape indicates which interface to use.

**Totals.** "How much did we use, and what did it cost?" is an aggregate question, typical of IT, FinOps, and platform teams. The Claude Enterprise Analytics API and the Claude Code Analytics API exist for it. A team that already calls the Compliance API still has setup to do, because the analytics APIs take different keys and are provisioned on their own.

**Events.** "What happened, and who did it?" calls for one record per event. Security, legal, and compliance teams get those records from the Compliance API, the endpoints under `/v1/compliance/*`. The two API families are complementary, since one summarizes and the other itemizes.

Organization events have a second, smaller outlet. In claude.ai, an owner or primary owner can open Organization settings, go to the Data and privacy page, and download a CSV through the audit log export. That feature is separate from the Compliance API and has three limits: the lookback window is capped, CSV download is the only format, and no chat, file, or project content is available. Anything that runs repeatedly in code should be standardized on the Compliance API.

**Structure.** "Who is in the organization, and how is it configured?" concerns directory and configuration data. For Claude Enterprise organizations, the Compliance API enumerates linked organizations, members, roles, and directory groups, and it reads the effective settings in force for each organization. When the key covers the parent organization, the top-level container that centralizes identity, the directory endpoints return data from every linked claude.ai and Claude Console organization.